A podcast producer records interviews over Zoom and wants first to see which sessions were saved to the cloud, then to pull what one of them contains. Those are two separate permissions. In Zoom MCP, as documented in the OAuth guide of the partner-built Zoom plugin from Anthropic's knowledge-work-plugins repository, the `recordings_list` tool needs the scope `cloud_recording:read:list_user_recordings`, which Zoom labels "Lists all cloud recordings for a user." The `get_recording_resource` tool needs a different scope, `cloud_recording:read:content`, labeled "read recording content scope". Scopes are the granular permissions added to the Zoom app, and the guide says to add those required by the tools you want to use. To do both jobs, the producer adds both Recording scopes to the General app with user-level OAuth before authorizing it.